**Plugin marketplace configuration in Claude Desktop on 3P**

A plugin marketplace is a `marketplace.json` catalog that lists Claude plugins. In Claude Desktop on 3P, an administrator registers it in whichever place already holds the organization's configuration. There are three such places. Deployments driven by MDM or a bootstrap server take an entry in `allowedPluginMarketplaces`. Organizations that use the Enterprise Admin Console add it on the **Plugins** page under **Desktop 3P**. The in-app configuration window has a **Plugins** section with an **Add marketplace** button.